**Where are the docs for Anthropic's Go SDK, and how do I get a mistake in them fixed?**

The documentation for the Anthropic SDK for Go, the library that gives Go applications access to the Claude API, lives at platform.claude.com/docs/en/api/sdks/go. That address comes from the CONTRIBUTING.md file of the anthropics/anthropic-sdk-go repository on GitHub, and the repository's README points to the same page as the full documentation.

For a correction or any other change to that documentation, CONTRIBUTING.md gives one route: open an issue. Its exact words are "To suggest changes, open an issue."